Last night Oskar, a mobile developer, hand-edited a Claude Code configuration file in a hurry and left a bracket unclosed. This morning he tries to change the limits on Claude's shell commands, and the change won't save.

He is adjusting Bash sandboxing, which restricts where Claude's shell commands can write and which hosts they can reach. The `/sandbox` command reports `Sandbox settings not changed`, meaning Claude Code failed to save his change to `.claude/settings.local.json`. The reason in the error message starts with:

```text
Invalid JSON syntax in settings file
```

For this reason, the fix is to correct the JSON in `.claude/settings.local.json`. Oskar opens that file and closes the bracket. A different remedy applies when the message gives another reason: restart Claude Code in a folder you can write to, or set the `sandbox` keys in `~/.claude/settings.json`.